After switching her library help-desk bot to keep whole Claude API responses, Aisha noticed that patrons now see a raw Python object on screen instead of a sentence.

A full message object holds a list of content blocks, and only those of type `"text"` are meant for reading. A small Python helper pulls them out:

```python
def text_from_message(message):
    return "\n".join(
        [block.text for block in message.content if block.type == "text"]
    )
```

It walks through `message.content`, keeps each text block, skips other kinds such as tool use blocks, and joins the pieces with newlines. Aisha can call `text_from_message` on Claude's final response when displaying it to a patron, while the rest of her tool-handling code continues to work with the complete message.